Read access to a Kubernetes namespace's Secrets, or to `data/` on a Docker Compose host, is enough to read the key of a certificate authority (CA) supplied to a Claude Enterprise MCP tunnel. The exposure arises because supplying a CA with its key stores that key in the deployment. For this reason, the **Replace your own CA** procedure has you generate a CA dedicated to the one tunnel and never deploy the company CA.